An unnecessary skill carries two costs in Anthropic's Small Business plugin: the owner loses trust when it fails, and the router that matches requests to skills is cluttered for all later requests. Claude is therefore told to be direct when building isn't warranted. If a shipped skill like `invoice-chase` is close, Claude offers to check whether it covers the case first. If every instance of the task goes differently, Claude asks whether a checklist would serve better. Both responses come from the capture guide of the `build-agent` skill.